`ToolParam` is the starting point of a manual tool use loop in Anthropic's Go SDK for the Claude API: it defines each tool, with a name, description and input schema. The loop then checks the response's `StopReason`, executes the requested tools in your own code, and feeds `tool_result` blocks back to Claude. A `ToolParam` is wrapped in `ToolUnionParam` for the request's `Tools` slice, as with `addTool` here:

```go
tools := []anthropic.ToolUnionParam{{OfTool: &addTool}}
```